The **Organizations** step of the Claude for Government tenant setup wizard covers the requirement that a tenant have at least one organization, which must exist before anyone can be routed anywhere. If Anthropic already created an organization, the step lists it and the tenant administrator can move on. To add one, the administrator fills in the **Add organization** form on this step.